**To go back to last month's plugin build in Claude Enterprise, do I re-upload the old zip?**

No upload is needed. The Plugins API can point an organization-owned plugin at a version it already holds through `POST /v1/organizations/plugins/{plugin_id}` (scope `write:plugins`). In Python:

```python
client = anthropic.Anthropic()

plugin = client.organization.plugins.update(
    "plugin_01Hq3vX8kZcN2mB7pR4tY9wL",
    served_version_id="pluginver_01Jd5sK2nQ8wE4rT6yU1iO3p",
)
```

An earlier version rolls the plugin back, and a newer one promotes a build that was stored without being served. Members get the change before the response returns, and no new version is created. With content scanning on, the version must be one members can be served.

The call also pins the plugin, so later uploads are no longer served automatically. That pin cannot be removed through the API or in claude.ai.